A support lead reviewing a plan wants to click through a message's stages and see what a customer would see at each one. The author also has a remark that matters only when sending has failed.

The html-plan plugin's `doc-machine` element draws a lifecycle, and each state's screen goes in a `<div data-state="…">` inside it:

```html
<div data-state="scheduled"><doc-mock …>…</doc-mock></div>
<div data-state="failed"><doc-mock …>…</doc-mock></div>
```

The reader sees the diagram, one line about the current state, and that state's screen. A tap on a state moves there, and the arrows out of it light up.

For the remark, the current state is published like an answer. With a machine named `msg`, this content shows only in the `failed` state:

```html
<div data-if="msg=failed">…</div>
```